A parking garage app has answered driver questions with Claude Haiku 3.5, then Claude Haiku 4.5, then Claude Haiku 5.5. Its developer wants Anthropic's detailed documentation for all three, found one link, and tried editing the version digits to reach the others. The approach failed.

Each Haiku version is documented in a system card, and the three addresses have three different shapes:

- Claude Haiku 5.5 System Card: https://www.anthropic.com/document/claude-haiku-5-5-system-card
- Claude Haiku 4.5 System Card: https://www.anthropic.com/claude-haiku-4-5-system-card
- Claude Haiku 3.5 and Sonnet 3.5 System Card: https://www-cdn.anthropic.com/c7822cdc35ad788ec87e14b3a9d45010f1f86c38.pdf

The Claude Haiku 5.5 address includes `/document/`, and the Claude Haiku 4.5 address does not. Claude Haiku 3.5 shares its card with Claude Sonnet 3.5, and that link points to a PDF. Copying the links from the Claude Platform "Model cards" page avoids the guesswork.